**Q: Smoke tests for the sample Zoom Team Chat bot?**

There are four, in the testing checklist of the chatbot setup example that ships with the Zoom plugin (partner-built, in Anthropic's knowledge-work-plugins repository). The sample bot's slash command is `/mybot`, and the checks are:

- `/mybot help` shows the help message.
- `/mybot ping` responds with "Pong! 🏓".
- `/mybot demo` shows buttons.
- Clicking a button sends a confirmation message.

The first three exercise the sample's handler for `bot_notification`, the webhook event for a slash command or direct message. The last one exercises its handler for `interactive_message_actions`. The demo buttons are Option A, Option B and Cancel, and clicking Option A returns "✅ You selected Option A".